**Which branch runs a custom `get_weather` tool?**

Consider an application that defines a `get_weather` tool, executes it in its own code, and branches on the `stop_reason` field of each Claude Messages API response. The code that executes `get_weather` does not belong in the `pause_turn` branch, because a stop to call a developer-run tool never produces that value. When Claude halts so that the application can run such a client tool, the response says `tool_use`.